The `/competitive-analysis` slash command in the research-agent demo of Anthropic's anthropics/claude-agent-sdk-demos repository tells the agent to use multiple researcher subagents. In this demo, researchers are the subagents that gather information from the web. The command's "Research Approach" lists five kinds of material for them to cover:

- Company website and official materials
- News and press coverage
- Industry analyst reports
- User reviews and feedback
- Financial information (if public)